**Our security lead wants workload credentials handled for us rather than by hand. Which MCP tunnel deployment does that after the Docker quickstart?**

Look at the Helm deployment. MCP tunnels, which connect Claude to a private MCP server and are in research preview on Claude Platform, have two production paths after the quickstart. Helm runs the tunnel on Kubernetes with automatic credential management. Docker Compose gives you a hardened deployment on a single host, and it works whether or not you use programmatic access. The quickstart itself uses Docker Compose with manual credential provisioning because that is the shortest route for local testing. For production, move to the Helm path if you run Kubernetes, or to the hardened Compose path for one machine.